`trustBootstrapDelivery` ("Trust bootstrap-delivered settings") is a boolean key for Claude Desktop on third-party (3P) deployments, available since version 1.26832.0. It skips the consent prompt that users see for what the bootstrap server delivers, which covers settings such as sign-in addresses, inference endpoints, helper scripts and connectors. Left unset, the prompt is skipped only if machine-wide device management set the bootstrap URL. Where a machine-wide device management profile does set `bootstrapUrl`, users are asked only if this key is `false`. It is an MDM only key.